**What user profiles let Anthropic do**

User profiles, the opaque per-customer IDs that platforms building on Claude send with their requests, let Anthropic tell each end customer's traffic apart. This separation matters when misuse occurs. Because Anthropic can see which profile the traffic came from, a restriction or ban can apply to that one user profile instead of the platform's whole organization.